**`user-profiles-billing-2026-10-01`**

`user-profiles-billing-2026-10-01` is the beta header value for Claude Platform linked billing. Only Claude API requests that send `billing_policy` need it, and any that send `billing_policy` without it fail with `400 invalid_request_error` and no error code. Adding the header fixes that cause. The identical error appears when `billing_policy` itself has a missing or invalid field, in which case the field needs correcting.